Tasks, memory, and a visual dashboard are the three things that a user of Claude's Productivity plugin initializes, and a single slash command covers all of them. The tasks live in a markdown list that Claude reads and writes, while the memory teaches Claude the user's shorthand. The command that sets them up is `/start`.

```
/start
```